**Hi! "Media erasure" sounds drastic. Is that a soft delete my customer can undo, and can the role wander outside the media folders?**

It is a hard delete, limited to two prefixes. The media-erasure role in the Amazon S3 Terraform setup file for a customer-held bucket with Claude Platform's Enterprise Frontier Safeguards (EFS) has exactly two statements. `ListMediaVersions` allows `s3:ListBucketVersions` to find versions, and `HardDeleteMediaVersions` removes them permanently:

```hcl
{
  Sid      = "HardDeleteMediaVersions"
  Effect   = "Allow"
  Action   = "s3:DeleteObjectVersion"
  Resource = ["${local.bucket_arn}/media/*", "${local.bucket_arn}/safeguards-data/media/*"]
},
```

Listing and deleting both stop at `media/*` and `safeguards-data/media/*`. The policy grants nothing else: the role can't read objects, can't write objects and has no KMS actions.